**Recovering after a project can't reach its repository**

Getting work moving again after a GitHub access error in a Claude Code project takes two steps: restore access, then have Claude start a new thread for that task by asking in the project conversation. For the first step, look at the error message. When it lacks a button, follow the GitHub access setup steps. When it includes one, such as **Select repositories** or **Install on GitHub**, click it. Threads are the sessions Claude runs for a project's tasks, and Projects are a public beta across Pro, Max, Ultra, Team, and Enterprise plans.